A project or an artifact is created on one day only, so adding up daily creation counts never counts the same item twice. The total across a multi-day window therefore equals the true number of distinct creations, with no approximation. In the Claude Enterprise List User Activity endpoint (`read:analytics` scope), this holds in date-range mode (`starting_date` to `ending_date`) for two creation counts recorded under Chat and Cowork unified, Cowork's features in claude.ai chat: `sessions.artifacts_created_count` and `chat.distinct_projects_created_count`, both within `chat_cowork_unified_metrics`.